**Porting note: from an `ant` CLI prototype to a Python script that captions images**

A prototype built with `ant messages create` can point at a local file, because the CLI's `@` prefix base64-encodes binary files for you. In its YAML request, the image block looked like this:

```yaml
- type: image
  source:
    type: base64
    media_type: image/jpeg
    data: "@./vision-example.jpg"
```

In the Python version, the script does the encoding and passes the result as `data`. The image block and a text block share the `content` array of one `user` message to Claude Opus 5.6:

```python
import anthropic
import base64
import httpx2

image_url = "https://platform.claude.com/docs/images/vision-example.jpg"
image_data = base64.standard_b64encode(httpx2.get(image_url).content).decode("utf-8")

message = anthropic.Anthropic().messages.create(
    model="claude-opus-5-6",
    max_tokens=1024,
    system="Answer directly with a one-line caption and no introduction.",
    messages=[
        {
            "role": "user",
            "content": [
                {
                    "type": "image",
                    "source": {"type": "base64", "media_type": "image/jpeg", "data": image_data},
                },
                {"type": "text", "text": "What is in the above image?"},
            ],
        }
    ],
)
```

Shaping the caption is the remaining job. A prefill, a last `assistant` message that Claude continues, is unavailable: Claude Opus 5.6 returns a 400 error for one. The `system` field therefore describes the format and asks for a direct answer. That instruction doesn't guarantee the response's opening, so the script should inspect the text.

If the script later needs JSON that follows a schema, structured outputs are the tool, since they make the response conform. An `enum` in the schema confines a value, such as a category, to fixed options, except for capitalization on Claude 5.5 and earlier models.